# The 400 and 403 errors of Claude Tag's Create Bundle Credential endpoint

Claude Tag stores secrets for outside services as credentials on a Bundle, and sessions that use the Bundle reach those services with the credential added to their requests. Credentials are added with the beta call `POST /v1/organizations/claude_tag/bundles/{bundle_id}/credentials`. When it refuses a request, it pairs an HTTP status with a named code, and the status gives a first sorting of those codes.

Status 403 has five codes:

- `api_key_scope_missing`
- `claude_tag_writes_not_enabled`
- `compliance_configuration_restricted`
- `organization_level_scoped_api_key_required`
- `remote_sessions_not_enabled`

Status 400 is more mixed, and a common mistake is to read every 400 as a malformed body. Some 400 codes describe the Bundle named in the path. With `bundle_on_call`, the Bundle is one that claude.ai manages, and the API cannot change it. With `bundle_attachment_not_supported`, the obstacle is an attachment on the Bundle that the API does not support editing, which leaves claude.ai as the only place to change that Bundle. A well-formed request receives either answer all the same.

Other 400 codes do point at the contents of the request. `credential_host_not_allowed` is one of them: among the hosts requested is one that no credential is permitted to reach.

Two more codes complete this sample of the 400 group, `cmek_not_ruled_out` and `cmek_operation_unsupported`. They are easy to file under 403 next to `compliance_configuration_restricted`, but both arrive with status 400. A client that branches on the code rather than on the status handles them, and the Bundle-level codes, without confusing them with a bad host.